# Worked example: an MCP tool call that needs a GitHub username

This example follows one Multi Round-Trip Requests (MRTR) exchange under the 2026-07-28 Model Context Protocol (MCP) specification. MRTR is the pattern by which a server obtains extra input while handling a client request.

**First request.** The client sends `tools/call` with id 1 and the parameters for the tool.

**The server asks for more.** It cannot continue without a GitHub username, so its response to id 1 says that input is required. The `inputRequests` map in that response holds one elicitation, which is a request to collect information from the user:

```json
{
  "github_login": {
    "method": "elicitation/create",
    "params": {
      "mode": "form",
      "message": "Please provide your GitHub username",
      "requestedSchema": {
        "type": "object",
        "properties": { "name": { "type": "string" } },
        "required": ["name"]
      }
    }
  }
}
```

**The client gathers the answer.** It prompts the user, who enters `octocat`. The client records this in an `InputResponses` object, a map whose keys match those of the server's `InputRequests` map and whose values are the client's results. An elicitation is answered with an `ElicitResult`; other request kinds get results such as `CreateMessageResult` or `ListRootsResult`.

```json
{
  "github_login": {
    "action": "accept",
    "content": { "name": "octocat" }
  }
}
```

**The retry.** The client issues `tools/call` again as a fresh request, here with id 2. It repeats the original params and adds the collected input.

**The final result.** With the username in hand, the server completes the operation. Its result answers the retry, so it arrives on id 2 and not on id 1.